# When a Claude Tag Bundle has no room for another network rule

A Claude Tag Bundle can hold only so many network rules, called Bundle Domains. Once it is full, a `POST` to `/v1/organizations/claude_tag/bundles/{bundle_id}/domains` in the beta Claude API fails with HTTP 400 and the code `domain_limit_exceeded`, which no operation other than a create produces. The status alone does not identify the cause, because `bundle_attachment_not_supported`, `bundle_on_call`, `cmek_not_ruled_out`, `cmek_operation_unsupported` and `credential_host_restricted` also arrive as 400. Read `error.details.error_code` in the response body to tell them apart.